Seven skills cover separate areas of MongoDB work: stream processing (`mongodb-atlas-stream-processing`), client connections (`mongodb-connection`), MCP server setup (`mongodb-mcp-setup`), queries from natural language (`mongodb-natural-language-querying`), query optimization (`mongodb-query-optimizer`), schema design (`mongodb-schema-design`) and search (`mongodb-search-and-ai`). Together with a component called MongoDB that runs on the user's computer, they are the contents of MongoDB (Self-Managed MCP), a Claude marketplace plugin.